**Tokens that still run in the old workspace**

Freshly refreshed customer tokens can turn out to run in the workspace that an app has just left. That happens when the refresh lands in the few minutes before `auth.claude.com` receives the new setting. Archiving the old workspace revokes the OAuth tokens of its customers, so that action belongs at the very end, after the refreshes and repeat approvals. Both points apply when changing the default workspace of a Linked billing app, part of the Claude Platform OAuth beta.